An engineering manager wants the upstream behind his LLM gateway to learn which client sent each request: the command line or something built with the TypeScript SDK. He was about to invent a custom header for it.

Claude Code v2.1.346 or later can already supply the name. On requests through a gateway, it can add a `cc_entrypoint` key to the JSON string in `metadata.user_id`. The value is the client name from the system prompt attribution block, such as `cli` or `sdk-ts`. To pass the name upstream, the gateway forwards `metadata.user_id` unchanged. Requests succeed without the key.

If the key is missing for some developers, he should check their environment. When Claude Code runs with `CLAUDE_CODE_ATTRIBUTION_HEADER=0`, it omits `cc_entrypoint` along with the attribution block.